An operations lead at a property firm has connected her agent to the ticketing system, the calendar and the tenant database. It can read and write to all of them, yet it does not know how her team actually closes out a maintenance request. She asks whether she picked the wrong technology.

Anthropic's answer is that she has half of the pair. The Model Context Protocol (MCP) gives an agent access to tools and data held in external systems. Skills supply the procedural knowledge of how to use those tools to accomplish real work, which is the part her agent lacks. Anthropic calls the two complementary and says the most capable agents use both. It adds that skills are what let MCP servers scale beyond a handful of connections, which matters as she plugs in more systems.